To let Claude patch a tide-table generator, a marina's developer has it emit long shell one-liners that rewrite lines in place. The patches are hard to read, and she wants editing handled separately from running.

Claude Platform has two tools that pair well for this. The text editor tool views and modifies text files, for debugging, fixing and improving code. The bash tool (`bash_20250124`) lets Claude request a shell command, which her application runs in its own session and reports back in a `tool_result` block.

With both tools in the request, Claude edits the generator script with the text editor tool and then requests the command that runs it through the bash tool. The output shows whether the tide calculations now complete. Her application runs whatever Claude requests, so the session belongs in an isolated container or virtual machine under a least-privileged user.